A contact who has left a company stops matching that company, so a search limited to watched accounts would miss departures. The search therefore runs over a champion set: a tag passed as `memberLabelId`, or a contact segment not defined by current company passed as `memberSegmentId`. If no such set exists, departures cannot be detected and the seller is told so. Job moves are filtered with `memberJobChangedAt` over the last 90 days, and three non-default properties have to be asked for: `currentCompany`, `previousCompany` and `jobChangeDate`. This is how the Common Room plugin's `watchlist` skill finds buyer and champion moves.